Dataplane V2 and Calico are the two network plugins named for Google Kubernetes Engine (GKE) in a self-hosted Claude Managed Agents install. Either one meets the requirement for a plugin that enforces NetworkPolicy. The GKE cluster also needs Kubernetes 1.30 or later, the Agent Sandbox add-on (which supplies the Agent Sandbox controller), and a GKE Sandbox node pool (whose nodes run gVisor). Other kinds of cluster follow the same install steps, with different cluster prerequisites and a few different chart values.